**I've spent a while hunting for pool-size and network options to pass when creating a self-hosted Claude Managed Agents environment from Python. What are the field names?**

There aren't any. The config for a self-hosted environment holds `type` and nothing else:

```python
client = anthropic.Anthropic()

environment = client.beta.environments.create(
    name="self-hosted", config={"type": "self_hosted"}
)
```

This call, in the Python SDK's beta namespace, gives you an environment with an ID of the form `env_...`. Pools, capacity and networking have no sub-fields because the containers run on your infrastructure, and you manage those matters there. After creation, generate an environment key on the environment's page in the Console and start a worker, then point sessions at the `env_...` ID.